**Q: I assumed every Enterprise customer automatically qualifies for Claude Code's PR review feature. Our org has zero data retention turned on, though. Can we still use it?**

No. Code Review for Claude Code, the feature that posts findings as inline comments on GitHub pull requests, is available on Team and Enterprise plans, but there is an exception: organizations with zero data retention enabled don't have access to it. Being on Enterprise isn't enough if that setting is on. To use Code Review, an organization needs to be on a Team or Enterprise plan and must not have zero data retention enabled.